To see one row per value of a project tag such as `cost_code` in a Claude Platform usage or cost report, send `group_by[]=tags.claude_project[cost_code]`, whose value has a dot after `tags`. To keep only usage tagged `CC-4410`, send `tags[claude_project][cost_code][]=CC-4410`, which has a bracket there instead. Swap in your own tag key and value, but leave `claude_project` unchanged. Both forms contain brackets, so a cURL call to the Usage and Cost Analytics API needs `-g` to pass them unaltered. Project tag reporting is beta (`analytics-usage-cost-2026-08-24`).